Keyword matching runs the front of a climbing gym's messaging bot: if a member types "book" or "reserve", the code fires the calendar function. It misses "put me down for Thursday's belay class" and misfires on "what did I book last year?"

Tool use in the Claude Messages API moves that decision to the model. A tool is a function the app describes to Claude, and the request lists such functions in a `tools` array sent alongside the user message. Claude then determines whether to call one from two inputs: what the member asked and the tool's description. A Python example with `claude-opus-5-6`, where `client` is an `anthropic.Anthropic()` instance:

```python
response = client.messages.create(
    model="claude-opus-5-6",
    max_tokens=1024,
    tools=[{
        "name": "book_class",
        "description": "Book a member into a climbing class.",
        "input_schema": {
            "type": "object",
            "properties": {"title": {"type": "string"}},
            "required": ["title"],
        },
    }],
    tool_choice={"type": "auto", "disable_parallel_tool_use": True},
    messages=[{"role": "user", "content": "Put me down for Thursday's belay class."}],
)
```